# Troubleshooting a `customer-support/` Breakout That Has Stalled

These entries apply to the `customer-support/` breakout in Anthropic's Agent SDK workshop. A breakout is an exercise in assembling an agent from pre-built components, and this one, aimed at people in support, CX or customer-facing products, covers ticket triage, knowledge-base-grounded responses and escalation judgment.

**Problem: I cannot tell whether my edits are helping.**
Check that you ran the starting config first, because that run is your baseline. After it, alter a single thing in `config.py` (the component picks and system prompt) before each re-run, such as adding a sub-agent, adjusting the prompt or dropping a tool category. Judge whether the output improved or declined, then repeat. Changing and re-running should fill most of your time.

**Problem: I keep swapping components long after starting.**
The library offers six tool categories: `schedule`, `knowledge`, `support`, `ops`, `code` and `memory`. It also offers six sub-agents: `researcher`, `summarizer`, `classifier`, `verifier`, `writer` and `procedure_runner`. The choice among them usually stabilizes in the first 10 minutes. Past that point, move your attention to the system prompt, since prompt tuning is where the real work lies.

**Problem: The agent seems fine and I have time left.**
The workshop offers two stress tests for people who finish early. In the first, you go adversarial: try to make the agent give a wrong answer, then work out which prompt change would have prevented it. In the second, you swap scenarios by copying another breakout's `data/` folder, the mock JSON that its tools read, into yours and seeing whether your prompt still holds up.